Everything that a server-provided interface sends to its host application in MCP Apps travels as JSON-RPC, the base protocol of the Model Context Protocol (MCP), and those messages are loggable. This gives hosts a way to audit the traffic from UI content whose server might be untrusted. SEP-1865 (created 2025-11-21, now Final, with the current MCP specification as the authority on requirements) names the mitigation auditable messages.